A participant who wants to change the inventory agent in Anthropic's StockPilot workshop edits the Claude Managed Agents config, which is the file `agent.py` in the working copy `agents/starter/`. For comparison, the original agent with its 402-line prompt on the raw Messages API is kept read-only in `agents/before/`. The shared Claude Managed Agents helpers, `deploy` and `run_session`, are found in `agents/cma.py`.